C2PA Content Credentials are signed manifests embedded in a file's metadata. On the Claude API, they are carried by supported image, video, and audio files that Claude produces in the code execution tool's sandbox, when you download those files through the Files API. You don't have to do anything to enable the signing: requests stay as they are, and so does the code that handles responses.